**Textbook passage: from shortlist to running code**

Selecting a Claude model proceeds through a sequence of questions, and Claude Platform answers each in a different place. Claude Sonnet 5.6 serves as the example.

The opening question is one of trade-offs. Three factors compete: what the model is capable of, how fast it responds, and what it costs. The guide "Choosing the right model" (https://platform.claude.com/docs/en/about-claude/models/choosing-a-model) shows how to balance them. Claude Sonnet 5.6 is rated Fast at $2 input and $10 output per million tokens, while Claude Opus 5.6 is rated Moderate at $4 and $20.

A second question concerns how the candidate was evaluated. A system card records safety evaluations and deployment decisions, and the one for Claude Sonnet 5.6 is at https://www.anthropic.com/document/claude-opus-5-6-sonnet-5-6-system-card. It is a separate document from the launch post, which anthropic.com hosts at https://www.anthropic.com/claude-opus-5-6-and-sonnet-5-6.

Once the choice is made, the code needs a name for it. A model ID is the string that identifies the model in a request: `claude-sonnet-5-6` on the Claude API, but `global.anthropic.claude-sonnet-5-6` on Amazon Bedrock (bedrock-runtime). How IDs work, along with aliases and pinned snapshots, is the subject of "Model IDs and versioning" (https://platform.claude.com/docs/en/about-claude/models/model-ids-and-versions).

The last question is asked by software rather than by a person. A program that must know a model's capabilities or limits can obtain them from the Models API, documented at https://platform.claude.com/docs/en/api/models/list.

*Exercise:* An application lets its users switch among several Claude models. Which of these resources would its code consult? The answer is the Models API; the others are written for people to read.